The PR Steward repository file, `.claude/skills/steward/SKILL.md`, can open with frontmatter and continue with bullet rules. PR Steward is the Claude agent that works on GitHub pull requests, and this file, once merged to the default branch, sets its behavior for everyone in the repository. The version below names the work to take on and explains how to handle one file and one flaky check:

```markdown
---
name: steward
description: House rules for PR Steward in this repository
user-invocable: false
disable-model-invocation: true
---

- Work on failing checks, merge conflicts, and Important findings from Code Review.
- Leave comments from human reviewers to the author.
- Regenerate `package-lock.json` with `npm install`. Don't edit it directly.
- The `e2e-nightly` check is flaky. Re-run it once before you look for a cause.
```